Before any TikTok budget change is proposed, one skill in the Claude marketplace plugin TikTok Ads Optimizer - Automations.app looks at how spend is pacing, what the bids are, the learning status and the marginal cost. Its listing puts these checks ahead of the proposal. The read-only skill that does this work is tiktok-ads-auction-budget.